A Workspace in the Claude API can end up archived while External Storage remains attached to it, because the storage was attached while the archive was taking place. The fix is to archive that Workspace again (`POST /v1/organizations/workspaces/{workspace_id}/archive`), and the caller doing so needs the permission `data-controls:external-storage:attach` for the storage to be detached. The Workspaces API signals this state with HTTP status 409 and the error code `storage_attached_during_archive`.